**Q: My understanding is that StockPilot sends most notifications to the ops channel and saves @here for urgent stockouts. Correct?**

Yes. In the routing table of the notify-templates skill, from the StockPilot workshop in anthropics/cwc-workshops, the `ops` channel is the default and gets "almost everything": low-stock alerts, reorder recommendations, cycle-count adjustments and weekly reports. Adding `@here` to an `ops` message is reserved for two situations. The first is an active or imminent stockout on a top-100 SKU (stock-keeping unit). The second is a supplier delay that causes a stockout within 7 days. The skill's example of an `@here` case reads "0 on hand at WH-EAST, network out in <1d".